**Design note: a shared reporting subagent for Claude Code**

**Goal.** Analysts on several teams want a Claude Code subagent that answers data questions without changing the data. The design follows the `db-reader` example.

**Definition.** One Markdown file holds YAML frontmatter, including a `PreToolUse` hook that screens Bash calls, followed by the system prompt.

```markdown
---
name: db-reader
description: Execute read-only database queries. Use when analyzing data or generating reports.
tools: Bash
hooks:
  PreToolUse:
    - matcher: "Bash"
      hooks:
        - type: command
          command: "./scripts/validate-readonly-query.sh"
---

You are a database analyst with read-only access. Execute SELECT queries to answer questions about the data.

When asked to analyze data:
1. Identify which tables contain the relevant data
2. Write efficient SELECT queries with appropriate filters
3. Present results clearly with context

You cannot modify data. If asked to INSERT, UPDATE, DELETE, or modify schema, explain that you only have read access.
```

**Layers of protection.** The prompt comes first: it directs the subagent toward SELECT queries and tells it to decline requests to change rows or schema. The hook stands behind the prompt as a backstop and blocks commands with common SQL write keywords. Since it recognizes only those keywords and passes other writes, the third layer is a read-only database user, and the design depends on it.

**Platforms.** The `.sh` script suits macOS and Linux, where it must be made executable. Windows users need a validation script written in PowerShell, with `shell: powershell` added to the hook entry.

**Distribution and extension.** Plugins are the way to share Claude Code subagents across teams or projects. Should the subagent later need external tools or data, MCP servers provide that access.